**Q: Our gateway wants a short-lived token in a separate header, not the auth header. I assumed Claude Code's `apiKeyHelper` handles anything that expires. Right?**

Not for that case. Claude Code has two settings keys here, and the destination header decides which you need.

For a short-lived token in an extra header, use `customHeadersHelper`. Set that key to a command whose output is the header in JSON form.

For a credential that belongs in `Authorization` or `x-api-key`, use `apiKeyHelper`, a command that prints the credential itself. Claude Code places its output in those two headers.

Since your LLM gateway (the proxy between Claude Code and the model provider) expects the token somewhere other than `Authorization` or `x-api-key`, `customHeadersHelper` is the key to configure.